Style and naming nits can be kept out of a review without losing the bugs that break things, even when one call to Claude Opus 4.8 does both the finding and the filtering. Spell out what qualifies in place of a qualitative word like "important":

```text
report any bugs that could cause incorrect behavior, a test failure, or a misleading result; only omit nits like pure style or naming preferences.
```

Wording of this kind is a concrete reporting threshold for single-pass self-filtering.